The skill named `lucid` shares its name with the Lucid plugin for Claude and is one of the six skills that the plugin includes. It is for use when working on Lucidchart or Lucidspark tasks. Its marketplace description lists those tasks as searching or listing documents, fetching or summarizing content, creating or editing diagrams, exporting, sharing, commenting, and working with Lucid IDs and URLs.